A localization studio runs its translation pipeline on .NET, and one engineer has started sketching raw HTTP wrappers so the pipeline can work with Claude agents. She assumes that the official C# library covers ordinary message calls and nothing more.

The wrappers are unnecessary, because the Anthropic C# SDK supports Managed Agents. The feature is in beta, and its entry points hang off `client.Beta` on an `AnthropicClient` instead of sitting at the top level of the client:

- `client.Beta.Agents`
- `client.Beta.Sessions`
- `client.Beta.Environments`

Related namespaces exist alongside these three, so the list is not exhaustive. When she browses the client in her editor, the place to look is under `Beta`: agents are reached through `client.Beta.Agents`, sessions through `client.Beta.Sessions`, and environments through `client.Beta.Environments`.